Guests at a ski resort ask a concierge bot which lifts are open. The developer placed the lift status address in the bot's standing instructions, yet every attempt to read that page fails.

The cause is URL validation in the Claude API's web fetch tool. A URL that appears only in the system prompt can't be fetched, and neither can one that appears only in Claude's own output. Repeating the address in a user message makes it fetchable, as in this Python SDK call:

```python
client = anthropic.Anthropic()

response = client.messages.create(
    model="claude-opus-5-6",
    max_tokens=4096,
    messages=[
        {
            "role": "user",
            "content": "Which lifts are open? Lift status page: https://example.com/lifts",
        }
    ],
    tools=[{"type": "web_fetch_20250910", "name": "web_fetch"}],
)
```

The app can append the link to the guest's question before sending. Having Claude write the link out in a reply would change nothing, because its own text is not an allowed source.